**What the Final Quiz of AI Fluency for pK–12 Educators Covers**

AI Fluency for pK–12 Educators is a course on Claude Academy. Its last step is a final quiz, titled Course Quiz. The quiz is short: it has 8 questions, and Claude Academy lists it as taking about 6 minutes. The questions draw on three areas.

The first area is conceptual. The quiz goes back to the meaning of AI Fluency, the term in the course's title, and it pairs that with the limits of the technology by revisiting where generative AI falls short.

The second area concerns the 4Ds, and the quiz approaches them through practical situations. It looks at how each one of the 4Ds appears in everyday scenarios set in classrooms and schools.

The third area is student data. The quiz covers how an educator protects student data when using AI tools.

Taken together, the 8 questions span the definition of AI Fluency, the shortcomings of generative AI, the 4Ds in ordinary classroom and school life, and the protection of student data. An educator who reaches the end of AI Fluency for pK–12 Educators on Claude Academy can expect all of these subjects within the roughly 6 minutes listed for the quiz.